A `system.message` event appends system-level context to a Claude Managed Agents session (beta). It travels from the application to the session, so it is among the events you send and not among the session, span and agent events you receive. Its role differs from that of the other outgoing events, the `user.*` events, which start a session and steer it while it progresses.